`ip_allowlist_cannot_remove_last_range` is the 400 code that the Claude Admin API's IP allowlist endpoints (beta) return when the allowlist is on and the new list contains no ranges. Either keep at least one range, or have the allowlist turned off in settings before you send the empty list. A related code, 400 `ip_allowlist_would_lock_out`, appears when the allowlist is on and the new list omits the address that the request comes from. To clear that one, include a range that covers the address returned in `current_ip`.